**`tool_addition` and `tool_removal` in the Claude SDKs**

`tool_addition` and `tool_removal` are content blocks, placed on an appended `system` message, that change the tool set of a conversation while the cached prefix survives. They belong to a beta, and the Claude SDKs type them on `client.beta.messages`. In Python, where `tools` and `history` hold the conversation's declared tools and earlier messages:

```python
client.beta.messages.create(
    model="claude-opus-5-6", max_tokens=1024,
    betas=["inline-tools-2026-09-15"],
    tools=tools,
    messages=history + [{"role": "system", "content": [
        {"type": "tool_removal", "tool": {"type": "tool_reference", "name": "get_weather"}},
    ]}],
)
```